Real traffic sent too early can leave Sealed Safety Data in Anthropic-managed storage rather than in the Amazon S3 bucket you selected for a workspace. One server may already write to your bucket while another has yet to pick up the change. So the arrival of new objects under `slab/` or `safeguards-data/slab/` starts a 10-minute countdown, and only test requests without sensitive data belong in the workspace before and during it. This procedure confirms customer-owned storage in Enterprise Frontier Safeguards, which is in beta. For a bucket already fed by another workspace, your Anthropic account team has to be asked before real traffic starts.